Tool use on Claude Platform is how requests written in natural language get through to existing systems. Databases, internal APIs and filesystems are typical targets. The developer specifies the available operations and the shape of their inputs, Claude determines when and how to call them, and code runs the operation. In this role tool use is the bridge between a request and the system that fulfills it.